**Questions and answers: when the Claude Code diff mod touches git**

*What is the diff mod?* It is the built-in Claude Code plugin that shows uncommitted changes in the `/diff` pane. Its module is `hooks/register.ts`, with its parts under `hooks/`.

*Which events does it listen to?* `session.start`, `turn.complete` and `prompt.submit`; `command.run` for `diff`, `clear` and `resume`; `tool.call` for `Edit`, `Write`, `NotebookEdit`, `Bash` and `PowerShell`; `ui.render` for `PromptHint` and `Pane`; and the pane's `ui.close`, `ui.scroll`, `ui.focus` and `ui.key`.

*Does starting a session run git?* No. A single `git rev-parse`, at the root `vcs.detect` named at the start, runs once `/diff` or the first edit that may open the pane needs the repository. Even a "no repository" result is kept until `/clear` or `/resume` forgets it.

*Which tool calls refresh an open pane?* An `Edit`, `Write` or `NotebookEdit` counts only if it landed, meaning it was neither refused nor failed. A `Bash` or `PowerShell` command counts unless it was refused, so failed and interrupted commands still refresh.

*Can an edit open the pane?* The main loop's first landed edit pins the repository and asks to open it, if the terminal has room, checkpointing is on, and the session isn't a background one with `tui` set to `default`.

*What does one refresh cost?* In a repository with commits, a fetch usually makes two whole-tree reads and one narrower one:

```sh
git diff --numstat   # rows, which also give the totals
git ls-files         # untracked files
git diff             # hunks, limited to the shown files' paths
```